Royalty statements at a music distributor are checked by an agent that the team built and revises often. When a large batch is spread over many helpers, the developer of the Java back office wants each result tied to the revision that produced it, and had considered making the agent print a revision number in its replies.

Claude Managed Agents (beta) already reports this. A batch like this runs as a workflow run, an agent-written program that runs many agents in session threads. If the statement checker is listed under `predefined_agents` in the `workflows` setting of the `multiagent` block, the `agent` field of each thread that runs it shows its `id` and `version`. The Java and PHP SDKs name the list `predefinedAgents`; C# and Go name it `PredefinedAgents`.

A listed subagent's thread shows both values too. Agents that the workflow defines itself have neither.